**`thread_not_found` (Claude Messages API)**

`thread_not_found` is an error code that the Claude Messages API returns with HTTP status 404. It means no usable Thread state was found for `previous_message_id`, the field that names the response a request is continuing from. The fix is to start a new Thread by replaying the full conversation with the setting below. The error's `details` have the type `ThreadNotFoundErrorDetails`.

```
thread: {"type": "create"}
```